# Decision Guide: Picking a Host for a Worker That Mounts Memory

In a self-hosted Claude Managed Agents environment, your worker process downloads memory stores (the persistent memory files attached to a session) into the sandbox. The feature is a beta on the Claude API, enabled with the `managed-agents-2026-04-01` header. The operating system under the worker decides how much preparation is needed.

**Can the host run Windows?** It cannot. Memory files are opened with `O_NOFOLLOW`, which the worker requires, so only POSIX filesystems are supported.

**Is a Mac acceptable?** It works, with two points to weigh. The first concerns letter case. Volumes on macOS ignore case by default, so two memory paths whose only difference is capitalization collide there, and Anthropic's recommendation is a case-sensitive filesystem. The second concerns `/mnt`. Since the root volume is read-only, an administrator creates the directory on the data volume and uses `/etc/synthetic.conf` to make `/mnt` a symbolic link to `/System/Volumes/Data/mnt`. A different location is allowed as long as the `synthetic.conf` line points to it, but `/System/Volumes/Data/mnt` is the only one Anthropic has tested. That testing used macOS 26.7.1 and the `ant` CLI worker.

**What about another POSIX host?** A single command prepares it, giving the worker's user a writable parent directory:

```bash
sudo mkdir -p /mnt/memory && sudo chown "$USER" /mnt/memory
```

**What if each session gets its own sandbox?** In that sandbox-per-session pattern, the requirement moves to the sandbox image, which must include a writable `/mnt/memory`. Bind-mounting memory directories to the host is unnecessary, as the lasting copy of each memory lives in the store.